# Where Cowork keeps conversations and projects

In Claude Team and Enterprise organizations where Chat and Cowork are separate options, a Cowork session runs in one of two places. A local session runs on the user's computer, with code in an isolated virtual machine. A session in the cloud runs on Anthropic's infrastructure. The place where a session runs also determines where its data is kept.

Conversation history from a local session is stored on the user's computer. Anthropic's standard data retention policies don't apply to that history, and admins have no way to manage or delete it centrally. A session in the cloud works differently: the session and its files are saved to the member's Claude account.

Projects follow the same split. A Cowork project groups related tasks and gives them their own files, links, instructions, and memory. Everyone who has Cowork can use projects, and there are no separate admin controls for them. Project data for local sessions sits on the user's computer, while projects for sessions in the cloud are saved with the member's Claude account.

Enterprise plans add a way to retrieve session content. Cowork sessions via Claude, Claude Desktop, and Claude Mobile are captured in the Compliance API on those plans, and Claude Enterprise admins can use that API to retrieve the content of local conversations as well. Retrieval and deletion are separate capabilities here: deletion endpoints for local sessions aren't available yet, so an Enterprise admin can fetch a local conversation through the Compliance API but can't remove it that way.